The in-app configuration window of Claude Desktop, opened with **Developer > Configure Third-Party Inference…**, shows whether a profile manages a device's configuration. If it opens read-only on that device, the profile manages the configuration. If it is still editable, the profile doesn't, for example because it sets only app-behavior keys. The check matters because Claude Desktop withholds the Claude API account sign-in on devices with a managed configuration.